When one Lead Maintainer of the Model Context Protocol (MCP) project leaves and others are still in place, governance does not pause. Those who remain keep governing until a replacement is in the role, and they are the ones who choose that replacement. A single remaining Lead Maintainer makes the appointment, while several remaining Lead Maintainers settle it by majority vote. This arrangement, meant to let a transition happen without disrupting the project, is part of the Succession procedure in SEP-2085, dated 2025-12-05 and preserved in Final status as a historical record.